**Choosing a Claude Code hook by the problem it solves**

Anthropic's December 11, 2025 article on configuring hooks says that Claude Code hooks, shell commands that run automatically on session events, address three categories of problems. Each category points toward certain events.

**If the problem is repetitive manual steps:** PermissionRequest, which fires just before a permission dialog would appear, can auto-approve frequently run test commands or allow reads on specific directories without prompts. PreToolUse, which fires before a tool executes, can auto-approve safe repetitive operations to cut prompt fatigue. For running a formatter after file changes, PostToolUse handles it.

**If the problem is enforcing project rules:** PreToolUse can block `rm -rf` or force pushes, validate file paths before writes so files are not overwritten by accident, and modify tool inputs to add project-specific defaults. PermissionRequest can block write access to production configuration files or deny commands matching a dangerous pattern, and its script may also choose to ask the user after all. Such guardrails run every time.

**If the problem is missing context:** SessionStart fires when a session starts or resumes, and its script's output joins the conversation context, which suits git status, TODO lists and environment context. UserPromptSubmit fires on each submitted prompt and can inject sprint context, validate requests or add dynamic context.

**If finished work needs checking:** Stop fires when Claude finishes responding and can verify task completion, run tests or generate summaries. SubagentStop does a similar job when a subagent completes, validating its output or triggering follow-up actions.